Suppose a company's proxy sends `claude.ai` and `api.anthropic.com` out through one address and uses a second address for a third Claude host. With only the first address on the Claude Enterprise IP allowlist (beta), the list is incomplete for Remote Tools, Cowork, Claude in Chrome, and the Office add-ins' work across apps feature. The second address must be added, because those features connect through that third host, `bridge.claudeusercontent.com`.